**A successful pushed authorization request doesn't rule out a conflict**

In the linked billing beta of Claude Platform OAuth, the pushed authorization request goes through even when the organization or user profile already has a connection. An app needs to look for the conflict at two later points. One is the redirect, which carries the error and the app's `state` when the person comes back. The other is the code exchange at the token endpoint, which fails when the connection was created after approval. At both points the error is `user_profile_already_linked`.